**My roommate gets interactive diagrams inside Claude's answers on her laptop, and I never see them on my phone. Do I need a more expensive plan?**

Your plan isn't the limit here, but your device is. Claude's inline visuals, the diagrams, charts and tools drawn within a chat response, are available on all plans while the feature is in beta. They work on claude.ai on the web and in the desktop apps, and they don't work on mobile yet. Switch to claude.ai on the web or to a Claude desktop app and ask your question there. If Claude answers with text alone, "show me" brings in a visual.